An MCP tool allowed by its exact name used to prompt on each call in Chat and Cowork if a wildcard entry like `"*"` carried the value `ask`. Those repeated prompts ended on 2026-12-08 with Claude Desktop v18.57950.1 in third-party (3P) deployments, while Code kept Claude Code's usual approval. The `allow` and `ask` values in question belong to `toolPolicy` in `managedMcpServers`.